An unexpected resource count at Terraform's confirmation prompt is a reason to stop during the first apply of `customer-bucket-setup-gcs.tf`, the Google Cloud customer-owned storage file for Enterprise Frontier Safeguards (beta). Decline with `no`, overwrite the file with a new download from the Claude Console, and repeat both commands, `terraform init` and `terraform apply`. A mismatch that persists goes to your Anthropic account team. The only summary that warrants `yes` on that first run reads `Plan: 42 to add, 0 to change, 0 to destroy.`